A lab's data pipeline tells Claude to run a helper script from an uploaded bundle, and the developer built the path out of the ID returned at upload: `/skills/skill_01AbCdEfGhIjKlMnOpQrStUv/clean.py`. The script is not at that location.

The bundle is a custom Agent Skill. When Skills are specified in the `container` parameter of a Claude Messages API request, their files are copied into the code execution container at `/skills/{skill-name}/`. That directory takes the Skill's name, not its `skill_01...` ID. For a custom Skill, the name is the `name` value in its `SKILL.md` frontmatter. If the lab's file declares `name: assay-cleanup`, the directory is `/skills/assay-cleanup/`. An Anthropic pre-built Skill follows the same rule, so the PowerPoint Skill lands in `/skills/pptx/`.

The `skill_01...` ID still has its place: it is the `skill_id` value that identifies a custom Skill in the request.